**We'd like our GKE pods to call the Claude API using only their Kubernetes identity, with no Google service account binding. Possible?**

Yes. Binding Kubernetes service accounts to Google service accounts is optional for Claude API Workload Identity Federation. GKE pods can use the cluster's own OpenID Connect (OIDC) issuer together with a projected `serviceAccountToken` volume. The issuer URL has this form:

```text
https://container.googleapis.com/v1/projects/PROJECT/locations/REGION/clusters/CLUSTER
```

The difference to plan for is the issuer: it's specific to that cluster rather than the shared `accounts.google.com` issuer that covers Cloud Run, Compute Engine, and GKE with Workload Identity. For setup, follow Anthropic's Kubernetes pattern for Workload Identity Federation instead of the Google Cloud one.